**Decision guide: which file answers which question in `examples/support-desk`**

The support-desk example in Anthropic's `single-agent-loop-kit` repository starts as a router with six subagents, and it is used to practise auditing those subagents and deciding which to fold into one main agent loop. Folding means turning a subagent into a skill and tools inside the main agent. The right file to open depends on the question and on whether the audit is done.

**If you need the procedure,** read `RUNBOOK.md`, which describes running the kit on this example.

**If you want to see how the subagents get called,** use `traces/traces.jsonl`. Its 200 production traces are synthetic, and each line represents one subagent call.

**If you want to know whether a change broke something,** look at tasks t13 to t19 in `evals/golden.jsonl`. They are tagged `break-check` and exist for that purpose. Tasks t01 to t12 in the same file have a different job, which is covering each domain.

**If you want to see the agent in single-loop form,** open `single_loop/`. It holds the same support agent as a single loop and is presented as one end state.

**If you have finished the audit and want to check your verdicts,** read `ANSWER-KEY.md`. It gives the verdict that each subagent was built to deserve, and it should wait until after the audit.

**If you have finished the audit and want to see real runs,** go to `example-run/`, which has the same timing rule. Two actual runs of the runbook are stored there. The plan, results, traces and diff are kept for a fold, and in the `as-tool/` directory for a subagent called as a tool.